**Command to launch the warmup exercise in Anthropic's agent-sdk-workshop?**

Use the `workshop` script with `breakout` and the exercise name `00-warmup`:

```bash
./workshop breakout 00-warmup
```

That starts "Warmup — The Bridge", which is the guided demo's company-briefing agent configured in the breakout style. Keep the command handy, because the exercise has you run it repeatedly. The first run uses the starting config, which has tools, subagents and memory all on. You then remove `"memory"` from `TOOL_CATEGORIES` and re-run, and after that you empty out `SUBAGENTS` and re-run again. The last suggested step is to rewrite `SYSTEM_PROMPT`.